`anthropic.RateLimitError` in the Claude API Python SDK (latest version) catches HTTP 429 responses, and that includes the one that the Messages API returns when the monthly spend cap is reached, with error code `enforced_spend_limit_reached`. Listing `anthropic.EnforcedSpendLimitReachedError` above it separates the cap and leaves `RateLimitError` with any other 429.

```python
client = anthropic.Anthropic()

try:
    client.messages.create(
        model="claude-opus-5-6",
        max_tokens=1024,
        messages=[{"role": "user", "content": "Name three rivers"}],
    )
except anthropic.EnforcedSpendLimitReachedError as e:
    print("Monthly spend cap reached:", e.api_message)
except anthropic.RateLimitError as e:
    print("Rate limited. Request ID:", e.request_id)
```